**Q: For the EFS bucket, a colleague suggests just lifting the allowed-domains policy during the Terraform run. Is that a one-time thing?**

Not necessarily. `constraints/iam.allowedPolicyMemberDomains` accepts only whole organizations, so it can't name Anthropic's individual service accounts. For Enterprise Frontier Safeguards (EFS, in beta) customer-owned storage on Google Cloud, you have two ways around that.

Your colleague's route is valid: remove the constraint from the project, apply, and restore it. The catch is that you repeat the sequence at any later apply that adds or replaces a grant.

The alternative is to enforce `constraints/iam.managed.allowedPolicyMembers` on the project, listing your own organization and the required accounts (Anthropic's seven and your project's Cloud Storage service agent), and then override `constraints/iam.allowedPolicyMemberDomains`. With either route, allow up to 15 minutes for a policy change to take effect.